On the Messages API, the sandbox arrangement is "bring your own": a developer whose agent needs a sandbox has to supply it. Claude Managed Agents, the other way to build on Claude Platform, comes with a choice between two options. One is a Linux container hosted by Anthropic, and the other is a self-hosted sandbox.